Safety Cases API 403 errors, which belong to Claude Compliance API error handling, are fixed according to what was requested. For Safety Cases themselves, the request needs a Console Admin API key (`sk-ant-admin01-...`) created while the Safety Cases API is available to the organization; a key created earlier gets a 403. For a flagged message, the 403 can have other causes and can carry other messages, so a new key is not the guaranteed remedy.